**Q: Before I link one of my apps to Claude, what am I agreeing to? What happens to the data, and can I undo it?**

Linking a service through a connector gives Claude access to that service on your behalf. Anthropic's April 23, 2026 announcement on connectors made three statements about the arrangement. First, your data from the connected app isn't used to train Anthropic's models. Second, the app doesn't see your other conversations with Claude. Third, you can disconnect the service at any time, so the link is reversible whenever you choose.